A pet-boarding business keeps its care instructions in text files, and one of them gave the wrong pickup time. The developer of the staff assistant had Claude's edit request on screen and needed to know which parts to act on.

With the Claude API's text editor tool (`text_editor_20250728`), a `str_replace` command swaps one string for another. It arrives in a `tool_use` content block of the Messages API response, named `str_replace_based_edit_tool`, with an `input` like this:

```json
{
  "command": "str_replace",
  "path": "pickup.txt",
  "old_str": "Pickup ends at 5 pm",
  "new_str": "Pickup ends at 6 pm"
}
```

The application extracts three values: the file path (`path`), the old text (`old_str`) and the new text (`new_str`). It performs the replacement in the file, where `old_str` must match exactly, including whitespace and indentation. It then reports the result back to Claude so that the exchange can continue.